Priyanka tests web forms for an online shop and lets her coding assistant act in the browser. Her sessions run with telemetry disabled. The approval prompts used to come from the browser extension, and after an update they come from the coding tool.

Claude Code 2.1.251 changed Claude in Chrome, the feature behind those browser actions, so that browser actions always go through Claude Code's permission checks. The change includes sessions with telemetry disabled. Those sessions previously used the Chrome extension's own prompts, which is the behavior Priyanka remembers.

From 2.1.251 on, she should expect Claude Code's permission checks to govern browser actions whether telemetry is on or off. A colleague with telemetry enabled and Priyanka with it disabled both have their browser actions checked by Claude Code.